Two cache-related fields can appear on one advisor tool definition in the Claude Messages API (beta header `advisor-tool-2026-03-01`), and they are separate settings. One exists only for this tool and controls whether the transcript read by the advisor model, when the executor model consults it, is prompt-cached across calls; that is `caching`. The other belongs to the properties every tool definition accepts, which the advisor tool supports too: `cache_control`, along with `allowed_callers`, `defer_loading` and `strict`.